Separating what all sandboxes share from what one kind of agent gets is handled with distinct files in the openshell-policy quickstart of the claude-quickstarts repository. The shared needs mirror `../openshell/policy.yaml`, with placeholders for the API's host and port, and live in `policy/base.yaml`; a test keeps the grants of both files identical. A kind of agent is described by its person-owned, signed limit on network access (`ceiling.yaml`), its starting grants (`policy.yaml`) and `task.md`, all in `policy/profiles/<p>/`. The public keys trusted to sign a ceiling are recorded in `policy/signers.yaml`.